**My understanding is that switching Claude Enterprise to our own AWS key is invisible to users, purely a backend change. True?**

Not entirely. When a Claude Enterprise organization uses customer-managed encryption keys (CMEK), meaning an encryption key that the organization owns in AWS KMS and grants Anthropic access to, some Claude Enterprise features turn off and others change.

Knowing which features are affected is one of the things to settle before you set up CMEK with AWS KMS, so find that out first and check it against what your teams rely on. The person doing the setup on Claude Enterprise must be an Owner or Primary Owner.